A presentation maker lets Claude build slides by calling an "add slide" tool whose input holds all the bullet text. Claude's chat remarks flow smoothly, but users complain that slide content is slower to start showing.

Fine-grained tool streaming on Claude Platform is aimed at this delay. It streams a tool call's input JSON without server-side buffering, which lowers latency on tool calls. In a Messages API stream, tool input travels as fragments in `content_block_delta` events whose delta has type `input_json_delta` and carries a `partial_json` string. A single fragment can stop in the middle of a word or value.

The developer should keep recovery limits in mind when drawing slides from early fragments. If the stream is interrupted mid-call, the tool use block cannot be partially recovered, and resuming is possible only from the most recent text block.